**Users upload screenshots and PDF brochures to our Claude API app and get long write-ups back. Which parts of that flow should I inspect for cost?**

Inspect both ends of it in the code. On the input side, the media check asks whether images, PDFs or large files enter the context at full size. Follow an upload from your handler to the request and see whether anything reduces it on the way.

On the output side there are two questions: how long the visible responses are, and what `max_tokens` is set to in the request. Note the typical length of those write-ups next to the `max_tokens` value you find. If the app logs `response.usage` per request, a representative day of those logs turns the input/output split from a guess into a measurement at no API cost.